**Q: If there's no state standard available for my history topic, the `k12-lesson-plan-creation` skill just uses a C3 indicator as the standard, right?**

No, that is ruled out. The social studies reference of this skill, from Anthropic's k12-teacher-skills repository, calls the C3 Framework an inquiry design framework, not a standards document. C3 is used for instructional design: the inquiry arc, sourcing, argumentation and civic action. The lesson's content scope and the verbatim text of the standard must come from the state standard. Claude is given two explicit prohibitions: never substitute a C3 dimension or indicator for the standard, and never fall back to C3 when a state standard is unavailable.